Deciding where Claude fits inside a financial firm and carrying out the rollout are the two jobs Anthropic had in view: the first belongs to AI leaders, the second to engineers. Both groups are the readers for whom Anthropic built its deployment guide for financial services, announced in the May 5, 2026 article "Deploying Claude across financial services."